`modernize-transform` and `modernize-uplift` are the commands that the Code Modernization plugin's `modernize-verify` sends users to for the remaining failures. A failing test or difference belongs in this group when the machine did not cause it, the notes do not call it intended, and it is not an untested P0 business rule. The next step is then the first command below, or the second for a same-stack uplift:

```
/code-modernization:modernize-transform $system <module>
/code-modernization:modernize-uplift $system
```

`$system` names the system, and `<module>` names the affected module.